**Case study: a contractor with two Claude Console organizations**

Imani builds prototypes for her own studio and for a client, and her account belongs to both Claude Console organizations. She calls the Claude API with the `ant` CLI.

Her first `ant auth login` opened a browser-based OAuth flow against the Console. Because she is in two organizations, the browser asked for the organization first and the workspace second. She had named no profile, so the CLI stored the sign-in under the active profile, which was still `default`. The token covered only the studio workspace she had chosen, so the client's resources stayed invisible.

Signing in again would not have helped, since a profile keeps its organization and workspace for later sign-ins, even after `ant auth logout`. She had two options: change the settings of `default` and sign in again, or add a profile. She added one:

```bash
ant auth login --profile client
```

No profile called `client` existed, so the sign-in created it, and she selected the client's organization and workspace. Passing `--workspace-id wrkspc_01...` would have chosen the workspace directly, with no workspace picker.

One side effect caught her attention. A sign-in that names a profile, by `--profile` or by the `ANTHROPIC_PROFILE` environment variable, makes that profile active. From then on, commands without a profile name ran as `client`, and a bare `ant auth login` would have signed in under `client` too.

Later she worked on a remote host with no browser. There `ant auth login --no-browser` printed the authorize URL, and she pasted the returned code into the terminal.